Goals for eval hill-climbing (`/claude-api hillclimb`) are not limited to a higher quality score. The workflow improves a Claude-powered app iteratively against a fixed eval, and while the usual target is quality going up, it is just as often cost or latency going down. Those two targets carry a condition: quality has to hold while the cost or the latency falls.